Before planning a move into a new country, Claude is directed to pick up the company's jurisdictional footprint (where it already has employees) and its escalation table. Both come from `~/.claude/plugins/config/claude-for-legal/employment-legal/CLAUDE.md`, the configuration file of the employment-legal plugin in Anthropic's claude-for-legal repository. Only after that does Claude load the `international-expansion` reference skill and carry out its full workflow. These are the first two instructions of the `expansion-kickoff` skill.